**Worked Example: Documenting a Denial**

A reviewer at a payer organization is using the Prior Authorization Review skill from Anthropic's anthropics/healthcare GitHub repository. Subskill 1 recommended PEND, meaning a request for more documentation. In Subskill 2 (Decision & Notification), the reviewer chooses Override, selects DENY and gives an override reason. The skill's instructions now govern what Claude writes.

**The reason.** Suppose the draft explanation reads only "not medically necessary". The skill lists that wording as a vague denial reason that should not be written. An acceptable version names the exact criteria that were not met and refers to the policy that contains them.

**Appeal rights.** The denial must state them. The skill calls appeal rights legally required, says always to include them in denials, and counts leaving them out among its common mistakes.

**The letter.** Providers and members receive these letters, so Claude is told to write at professional quality.

**The audit trail.** Everything is to be documented for defensibility. The rationale cannot be skipped, policy references belong in it, and confidence and quality metrics are recorded. The template for `waypoints/decision.json` has places for these:

```json
"rationale": {
  "summary": "...",
  "supporting_facts": ["...", "..."],
  "policy_basis": "..."
},

"audit": {
  "reviewed_by": "AI-Assisted Review",
  "review_date": "...",
  "turnaround_hours": float,
  "confidence": "HIGH/MEDIUM/LOW",
  "auto_approved": true/false
}
```

In this case `summary` explains why the request was denied, `policy_basis` holds the policy reference, and `confidence` takes one of its three listed values.